**Where the client ID goes in a Mac app**

The developer of a macOS tool for tabletop game masters has registered his app in the Claude Console and copied an ID beginning with `clid_` from the app integration's **Overview** tab. He now expects to write device-verification code by hand and can't tell where to start.

That code is unnecessary. The app side of App Attest, which lets genuine installations call the Claude API without a shipped key, is configured in Swift inside the Claude for Foundation Models package, Claude Platform's library for Apple Foundation Models. He adds the **App Attest** capability under **Signing & Capabilities** in Xcode and passes the client ID to `.appAttest(clientID:)`. The package requests the challenge, attests the device, obtains the access token, and requests new tokens as they expire after 1 hour.

The package is in beta, requires the OS 27 betas, and its APIs might change. Attestation fails in the Simulator.